**Choosing how to schedule work in Claude Code**

Start from what the job needs. When it must run reliably without your computer being involved, pick a Claude Code cloud task. When it has to reach files and tools on your own machine, pick a Desktop task. When you only want a quick repeated check during the session you are already in, type `/loop`. A customizable schedule is available in all three, so that requirement alone doesn't decide among them, and together they cover both recurring and one-off work.